Restricting Claude's web search to `example.com` and `docs.python.org` happens inside the tool definition of a Claude API request. Before sending it, check any organization-level allowed list in the Claude Console, because the request's list must be a subset of it or the API answers with a validation error. The allow field is `allowed_domains`. The block field, `blocked_domains`, cannot appear in the same request.

```json
{
  "type": "web_search_20250305",
  "name": "web_search",
  "allowed_domains": ["example.com", "docs.python.org"]
}
```